Position in the JSON determines how Claude structured outputs treat text that was configured to halt generation. Inside a string, or anywhere else the schema allows those characters, the text ends the JSON early. Where the schema does not allow it, it is counted as nonmatching output. This is the rule for stop sequences in schema-constrained requests on the Claude API.